Back up before you overwrite: on a Docker Compose host of a Claude Enterprise MCP tunnel, saving the new connect token wipes out the stored one. Your secrets manager needs a copy of the old token beforehand and should retain it until revocation. With the new value in the shell variable `TOKEN`, these are the write and the check, run in the deployment directory:

```bash
printf %s "$TOKEN" | sudo install -m 0400 -o 65532 -g 65532 /dev/stdin data/connect-token
sudo ls -l data/connect-token
```

A present-time timestamp and a nonzero size confirm success. The file being replaced is `data/connect-token`.